**Offline access: the two cases that call for it**

**Offline access** should be on when an app in Linked billing (Claude Platform, beta) bills with customers' own access tokens. An app bills that way in these cases:

- Code that you don't fully control calls Claude for a customer. An agent in a sandbox is one example.
- You want every billed request to use the customer's own access token.